**Q: New to Claude Tag administration. How do I let someone handle Claude's setup for one Slack channel?**

Make them a channel manager, which is available on the Enterprise plan. You need to be an Owner, or a Claude Tag admin whose role also sets **Identity & Access** to **Can manage**.

1. Go to **Claude's access > Channels** and open the channel's page.
2. In the page's header, select **Add managers**.
3. Search for people and groups, and select each one to add.

The channel must be a public or private channel. If it isn't listed, add Claude to the channel in Slack first. Afterward, check each manager's access level, because the role works only for members on the **Custom roles** level. Each manager must also be a member of the channel in Slack.